An Inference hooks frame is one request that Anthropic sends to a Claude Enterprise organization's AI security server, with a `type` of `"prompt"`, `"tool_call"`, or `"file"`. After sending any frame, Anthropic waits until the server responds or the verdict timeout elapses. Some organizations receive certain frame kinds and not others, so server code shouldn't count on seeing all three. It should also cope gracefully with a `type` value it doesn't recognize.